Preparing a research project for crises can be done in four steps: list what is likely to fail, look for ways to improve the project while fixing it, see the project as a set of possible paths, and review past cases. Those steps carry the names Anticipate Failure Modes, Upgrade Opportunities, The Ensemble View and Historical Examples. In that order, they are the four workflow phases of the Adversity Response Planning skill in Anthropic's Bio-Research plugin.